# Decision record: implement `zoom` for the dashboard agent

**Context.** The agent operates a monitoring dashboard on a 4K display through Claude's computer use tool, in which our code captures screenshots and performs the clicks that Claude requests. It runs on Claude Opus 4.6 with `computer_20251124`, the only version that model supports, which needs a beta header. Our entry never set `enable_zoom`, so zoom is off by its default of `false`. Clicks often land beside small icons. Such near misses usually have one of three causes: tiny targets, detail lost when downscaling a 4K+ source, or a distorted aspect ratio.

**Option A: change models on the same tool version.** Claude Sonnet 4.6 clicks with more mechanical precision than Claude Opus 4.6 and tolerates heavy downscaling better. Claude Opus 4.7 is roughly comparable to Claude Sonnet 4.6 in click precision, and its higher resolution limit calls for less downscaling.

**Option B: improve the image.** Capture at lower DPI or crop to the relevant panel, and preserve the aspect ratio in every resize.

**Option C: implement zoom.** The action lets Claude inspect one region at full resolution, which addresses near misses directly.

**Decision.** Adopt B and C now, and keep A in reserve.

**Consequences.** A later move to a model that supports `computer_toolset_20260801` becomes simpler. That toolset turns zoom on by default, so once the handler exists the entry needs no `configs`:

```json
{ "type": "computer_toolset_20260801" }
```

Had we skipped the handler, the migrated entry would need `"configs": {"zoom": {"enabled": false}}`, because omitting `configs` lets Claude call an action that the application must then perform.